The VideoDB server is the part of the VideoDB plugin for Claude that acts on a user's media. The plugin's marketplace listing describes what the server does: it uploads media, creates shareable playback/download links, switches collections between public and private, and sends webhook alerts and feedback. The listing adds that the server can permanently delete media, collections and analysis data.